"How many tiles for this floor?" is the kind of question a renovation calculator sends to the Claude API. Its eval compares replies with an answer key by exact match, and correct replies such as `1,200 tiles` fail against `1200`.

Exact-match and substring graders are often too rigid. Typical mismatches are thousands separators, units, `4` vs `4.0`, casing, whitespace, markdown fences and a sentence wrapped around the answer. The remedy is to normalise both the model output and the expected answer, or to accept a small set of equivalent forms. This Python helper applies the same cleanup to both sides:

```python
import re

def normalise(text):
    m = re.search(r"-?\d+(?:\.\d+)?", text.replace(",", ""))
    return float(m.group()) if m else None

def grade(output, expected):
    got = normalise(output)
    return got is not None and got == normalise(expected)
```

It takes the first number it finds, which suits single-number answers.